**How to combine a protein structure with variant notes in Claude**

These steps follow lesson 34 of the Claude Academy course AI Fluency for Scientists (beta), "Push the data capabilities: bring your data together," a 3-minute exercise using two open datasets on human hemoglobin.

1. Download the 3D structure from the Protein Data Bank. It records atom positions measured by X-ray crystallography and is mostly coordinates.
2. Download the variant notes from UniProt. This curated record covers the beta chain and is mostly text. If either file opens as text in the browser, save the page as a file.
3. Attach both files in your course chat in Claude and send:

```
Here are two very different datasets about human hemoglobin: its 3D structure, and notes on the known variants of its beta chain.

Bring them together. Read the note on each variant, group the variants by the effect it describes, and show them on a 3D structure that I can rotate and click. Then tell me what pattern appears that I couldn't see in either dataset alone.
```

4. Explore the result, then verify one variant. Click the sickle cell variant. The datasets number positions differently: it is position 7 in the notes and position 6 in the structure. See whether Claude noticed.
5. Stay in the same chat and ask what to gather next, because a fresh view of existing data is most useful when it points to the next piece of research:

```
What data should I go and collect that would build on what this analysis suggests? Give me three options. For each one, say what question it would answer and what result would surprise you.
```